Claude batch processing, offered as Message Batches, runs a large number of Messages API requests asynchronously. Its output is one result for each request submitted. Requests that a safety classifier declines are part of that count: they do not vanish from the output but return as `succeeded` results with the stop reason `refusal`. An application can therefore find refused requests by reading through the results of a batch that has ended.